To find out which key changed a plugin through the Claude Enterprise Plugins API, query the organization's Compliance API Activity Feed, where writes are recorded. No entry exists for a write that left every field and setting as it was. For plugins and versions that a key created, the `created_by` field names the same actor as the feed does. That actor is an `api_actor`, identified by the key's `apikey_` ID.